Early termination is a pattern in programmatic tool calling, the Claude API feature in which Claude writes code that calls your tools from a code execution container (tool version `code_execution_20260120` or later). The code stops making tool calls as soon as its success criteria are met. This Python script leaves the loop at the first healthy endpoint:

```python
endpoints = ["us-east", "eu-west", "apac"]
for endpoint in endpoints:
    status = await check_health({"endpoint": endpoint})
    if status == "healthy":
        print(f"Found healthy endpoint: {endpoint}")
        break  # Stop early, don't check remaining
```

If `us-east` reports `"healthy"`, the other two endpoints are never checked.